**I'm new on the valuations side. My manager wants to know which holdings moved this period and which moves mattered most. Does Chronograph GP for Claude help with that?**

It does, through the component called `chronograph-markup-markdown-brief`. A markup is an increase in a holding's valuation and a markdown is a decrease. Using Chronograph investment metrics, the component identifies which portfolio companies were marked up or down in the period and quantifies each change. It also surfaces the stated basis for the change. To answer the question of which moves mattered most, it ranks the changes by their impact on fund NAV, the fund's net asset value.